A solo developer asks Claude to grade her recipe assistant's answers and gets back free-form paragraphs. Her script cannot reliably find the pass or fail in them, but a bare yes or no would leave her no reason to read when she disagrees.

The Claude Cookbook guide "Retrieval augmented generation" asks for both in a fixed XML format. Its LLM-as-judge prompt, where Claude Sonnet 5.5 grades a generated answer against a correct answer, ends with this instruction:

```
Respond in the following XML format:
<evaluation>
<content>
<explanation>Your explanation here</explanation>
<is_correct>true/false</is_correct>
</content>
</evaluation>
```

The explanation comes first and the verdict second. `<explanation>` holds reasoning she can read, while `<is_correct>` holds `true` or `false` for her Python code to extract. Both tags sit inside `<content>`, which is wrapped in `<evaluation>`.